A toy maker's developer pasted a bulk-processing snippet into the Java service that drafts box copy with Claude. The snippet came without its header lines, and four class names are now underlined in red.

Those classes belong to the Java SDK's support for the Message Batches API, and they live in two packages. The three batch types share `com.anthropic.models.messages.batches`. `StreamResponse`, the type through which results are read, sits in `com.anthropic.core.http`.

```java
import com.anthropic.core.http.StreamResponse;
import com.anthropic.models.messages.batches.BatchCreateParams;
import com.anthropic.models.messages.batches.MessageBatch;
import com.anthropic.models.messages.batches.MessageBatchIndividualResponse;
```

Automatic imports deserve a second look. A class also named `BatchCreateParams` exists in `com.anthropic.models.beta.messages.batches`, meant for batches that need a beta feature and go through `client.beta().messages().batches()`. Code that calls `client.messages().batches()` needs the non-beta import shown above.